A developer behind a fleet scheduling tool skips any Anthropic access event whose ID is already in the database. A record that changed between two reads would go unnoticed.

Verifying the Access Transparency transparency log (beta, read through the Compliance API) includes re-checking events seen before. Whenever an event is read again from the Activity Feed, it must be served with the same index, its position in the log given by `transparency_log_leaf_index`. It must also yield the same leaf bytes, the version byte plus canonical JSON, as when it was verified.

Two more rules cover missing indexes. No event may lose the index it had, and while the organization is enrolled, no event may newly appear without one. Events served without an index on the first run are the pre-log history. The developer replaces the skip with a comparison against the saved record.